**Making the request fail when history was edited**

Q: Hi! I'm testing a tool-using agent on Claude Sonnet 5.5, and I suspect some code of mine alters earlier messages before resending them. I'd love the Claude API to just fail loudly when that happens. Is there a switch?

A: There is. Send the `thinking-binding-controls-2026-08-01` beta header and set `thinking.block_binding.prefix_mismatch_behavior` to `"error"`. Claude Sonnet 5.5 ties every thinking block to its conversation prefix: the system prompt, the `tools` array and all earlier messages. With `"error"`, the API rejects any request that replays a thinking block after that prefix has changed. In Python, pass `betas=["thinking-binding-controls-2026-08-01"]` to `client.beta.messages.create` along with this `thinking` value:

```python
{"type": "adaptive", "display": "summarized",
 "block_binding": {"prefix_mismatch_behavior": "error"}}
```

The rejection surfaces as `anthropic.BadRequestError`. Accounts created on or after August 31, 2026 already get a 400 for such requests by default.